**Q: Building an agent on Claude Managed Agents. I figured I'd reuse the tunnel our admins made in claude.ai to reach the internal MCP server. OK?**

No, that tunnel is for a different product. An MCP tunnel in Claude Enterprise makes a private Model Context Protocol (MCP) server available as a custom connector for members working in claude.ai, and its coverage stops there. For Claude Managed Agents, set up a separate MCP tunnel on Claude Platform. The same rule applies if your code calls the Messages API instead. A company that wants one private server reachable from both claude.ai and its API applications therefore ends up with two tunnels: the Claude Enterprise one and the Claude Platform one.